**Q: What kinds of data does the Canopy app in Anthropic's re:Invent coding agent demo keep track of?**

Canopy is a JIRA-like project management application specified in `prompts/canopy/BUILD_PLAN.md`, a file in Anthropic's GitHub repository `anthropics/riv2025-long-horizon-coding-agent-demo`. The repository was built for the AWS re:Invent 2025 demo and is now archived and unmaintained.

Besides projects, the build plan defines ten core data entities: issues, sprints, boards, users, labels, components, comments, an activity log, saved filters and custom fields. Each one is described as a list of fields with a `uuid` string `id`. Issues, sprints, boards, labels, components and custom fields each carry a required `projectId`, while comments and activity log entries attach to an issue through a required `issueId`.